`AnthropicAWS()` needs no constructor arguments in Python, provided the environment supplies its settings. This beta SDK client for Claude Platform on AWS takes the region from `AWS_REGION` and the workspace from `ANTHROPIC_AWS_WORKSPACE_ID`.

```python
from anthropic import AnthropicAWS

client = AnthropicAWS()
```

If it finds no workspace ID, the client fails with an error. A missing region is also an error, in the cases where the client needs a region.